Ingrid writes build tooling, and in her workflow every next step depends on the build's outcome. She has noticed that when her MCP server, a tool server connected to Claude Code, runs the build as a task, Claude carries on with other work in the meantime. She would rather have it pause until the build is done.

That background behavior comes from MCP tasks, which Anthropic announced as a public beta in the Claude Code terminal on Nov 6, 2026. Claude Code moves such a call to the background right away and delivers the result when the job ends. To make Claude wait instead, Ingrid sets this:

```
CLAUDE_CODE_DISABLE_MCP_TASK_BACKGROUND
```

With it set, Claude waits for the MCP task instead of having it moved to the background.